`Tesla_Research_Document_2024-10-27.md` is an example filename, with Tesla as the company and 2024-10-27 as the date. It shows how the placeholders in `[Company]_Research_Document_[Date].md` get filled in, and the `.md` extension marks the file as Markdown. Claude is instructed to save the Task 1 Company Research output under that pattern by the initiating-coverage skill, which sits in the equity-research plugin of the `anthropics/financial-services` repository that Anthropic maintains on GitHub.